Before writing handlers for a debugging console, Kenji wants to know what kinds of notifications arrive while Claude's answer comes in piece by piece. So far he has been guessing from scattered log lines.

Claude API streaming has six stream event types. Three concern the message as a whole: `message_start`, `message_delta` and `message_stop`. The other three concern a content block, which is one part of the reply, such as text or a tool use: `content_block_start`, `content_block_delta` and `content_block_stop`.

Since Kenji needs only the raw event iterator, he can pass `stream=True` to `messages.create()` in the Python SDK and print each event's `type`:

```python
for event in client.messages.create(
    model="claude-opus-5-6",
    max_tokens=64000,
    messages=[{"role": "user", "content": "Write a story"}],
    stream=True,
):
    print(event.type)
```

This form uses less memory than the `messages.stream()` helper but does not build the final message.